**Q: I was going to pass the current time straight in as the end of my range for a daily Claude usage query. The Claude Cookbook example does something with `time.min` instead. What is that for?**

It lines the query up with how the data is organized. The Messages Usage API, one endpoint of the Usage & Cost Admin API, reports token consumption in time buckets, which are fixed intervals containing aggregated usage. With `bucket_width` set to `"1d"`, each bucket is a day.

The Cookbook's Python code snaps timestamps to the start of the UTC day so that they align with bucket boundaries:

```python
from datetime import datetime, time

end_time = datetime.combine(datetime.utcnow(), time.min)
ending_at = end_time.strftime("%Y-%m-%dT%H:%M:%SZ")
```

The expression keeps today's UTC date and replaces the clock time with midnight.